After a checkout service slowed down unnoticed for an afternoon, the backend developer who owns it wants Grafana to raise an alarm next time, and she wants to set it up from code rather than by clicking. According to the Grafana endpoint reference in the grafana-api skill of `anthropics/claude-tag-plugins`, a Grafana-managed alert rule is created with `POST /api/v1/provisioning/alert-rules`. The body carries these fields:

```
{"title","folderUID","ruleGroup","condition",
 "data":[{"refId","relativeTimeRange","datasourceUid","model":{...}}],
 "noDataState","execErrState","for","keepFiringFor","labels","annotations"}
```

Each entry in `data` has its own `refId`, `relativeTimeRange`, `datasourceUid` and `model`. Because the request has a body, it needs `Content-Type: application/json` along with the bearer token. If her teammates should be able to edit the rule in the Grafana UI afterward, she also sends the header `X-Disable-Provenance: true`.